A consultancy maintains spend-reporting scripts for several clients who build on Claude. The scripts read Anthropic's legacy reports, and the clients differ in organization type and platform. One developer has been asked to bring all of them onto the Usage and Cost Analytics API, which is Claude Platform's API for usage and cost data and uses a beta header.

Two parts of that API's documentation on platform.claude.com matter here. First, credentials are documented for each organization type and each platform. The developer therefore looks up the credentials client by client, using that client's organization type and platform, and does not assume that one setup carries over.

Second, a migration table covers the move from the legacy reports to the Usage and Cost Analytics API. With the right credentials identified, the developer works through that table to update each script.